**The Melio plugin for Claude**

Melio appears among the plugins on the Claude marketplace, at claude.com/marketplace/plugins/melio. The plugin links a Melio account to Claude, and its listing sums up the purpose in one line: "Access your financial data, review what's due, and set up bills for secure payment in Melio."

The company behind it describes itself in that listing as a Xero company. Its stated customers are U.S. small businesses and accounting firms, which it helps to pay bills, get paid, and manage cash flow. The listing also says that Melio is "Trusted by over 100,000 businesses," a figure that is Melio's own claim.

Once the account is connected, a user can put questions to Claude in plain language. The listing names three things that a user can see this way: the bills that are coming due, what the business has already paid and to whom, and the payments that are waiting for approval.

The plugin also goes beyond reading data, because a user can take action in the account. When it is time to pay, the user can line up one payment or pay several bills at once, even when those bills belong to different vendors. The work is divided between two places. Claude prepares each payment, and the user then reviews and confirms it in Melio before any money moves.